Anthropic's server-side loop takes over on the Claude API when a turn calls only server tools (`web_search`, `web_fetch`, `code_execution`, `tool_search`). It runs the operation and feeds the output to the model before the response reaches the application. The application's part is then normally to read the final answer. One condition limits this: the loop can stop before it completes, and the most frequent cause is that it pauses.